Researching connectors, setting up authentication, and testing integrations can all be done from inside an AI IDE (integrated development environment) when the Tray workspace involved is in the US region. This claim comes from the Claude marketplace listing for the plugin called Tray iPaaS, which reads: "Research connectors, configure authentication, and test integrations without leaving your AI IDE."